**First step when moving to Claude Fable 5.2**

*Migrating to Claude Fable 5.2. Where do I begin, and which effort level?*

Begin with effort. Set `effort` to `high` explicitly, then run your evals at `medium` and `xhigh` as well.

On Claude Fable 5.2, the effort level sets how much the model thinks, how many tool calls it makes, how long a turn takes, and how many tokens it uses. `high` is the model's default on the Claude API and the recommended starting point.

Rerun the comparison even if you tuned effort on an earlier model. Effort levels rank the same way across Claude models, but the amount of thinking at each level can differ. Once effort is set, move on to reviewing the prompts and harness text you're carrying over.